An engagement census is a count taken before trimming the scaffold instructions of a Claude agent, meaning the prompt text that tells the agent how to work. For each instruction, the developer searches existing transcripts for the artifacts it demands: plan-file writes, forced reasoning blocks, capped or repeated reads, test suite runs after each edit, and narration phrases. The resulting counts show which instructions the model really acts on, so edits can be aimed at text that drives behavior.